# How to Request Progress Updates from an MCP Client

These steps apply to a client built on the Model Context Protocol (MCP), specification version 2026-07-28, that wants status updates during a long-running request.

**1. Pick a token.** A progress token is the identifier that ties updates to a request. It MUST be either a string or an integer. How you generate it is up to you, with one condition: it MUST be unique across all active requests, so two requests in flight at the same time cannot share one.

**2. Put the token in the request metadata.** The field is named `progressToken`, and it belongs inside `params._meta`:

```json
{
  "jsonrpc": "2.0",
  "id": 1,
  "method": "some_method",
  "params": {
    "_meta": {
      "progressToken": "abc123"
    }
  }
}
```

**3. Fill in the rest of `_meta`.** The JSON above is shortened for brevity. It leaves out the request metadata `io.modelcontextprotocol/protocolVersion`, `io.modelcontextprotocol/clientInfo` and `io.modelcontextprotocol/clientCapabilities`. Every MCP request MUST include the required `_meta` fields, so `progressToken` is added alongside them and does not replace them.

**4. Record the token.** Clients SHOULD track their active progress tokens, and the same recommendation applies to servers. A record of tokens in use lets the client match an incoming `notifications/progress` message to its request and check a new token for uniqueness before sending it.

**5. Do not depend on updates arriving.** The server MAY decide to send no progress notifications even though the request carried a token. The method response is what comes when the operation is complete.